Claude Managed Agents, the beta harness that runs Claude as an autonomous agent, works with these Fable, Mythos and Haiku models:

- Fable (three): `claude-fable-5-2`, `claude-fable-5-1`, `claude-fable-5`
- Mythos (four): `claude-mythos-5-2`, `claude-mythos-5-1`, `claude-mythos-5`, `claude-mythos-preview`
- Haiku (two): `claude-haiku-5-5`, `claude-haiku-4-5-20251001`

Several Opus and Sonnet models are supported as well, so these nine are only part of the full set.